**Fresh install of self-hosted Claude Managed Agents, and it won't connect to any MCP server. I thought an empty allowlist meant that everything is allowed?**

The opposite is true. With `mcp.allowed_hostnames` (`CMA_MCP__ALLOWED_HOSTNAMES`) unset, the self-hosted server connects to no MCP server at all. Add the exact hostname of each MCP server that it should be able to reach.

For each host, choose one of two forms:

* The hostname alone, such as `mcp.example.com`, permits every port.
* A `host:port` entry, such as `mcp.example.com:8443`, names a single port. Add one entry for each port that you need.

Don't mix the forms for the same host. Listing both `mcp.example.com` and `mcp.example.com:8443` keeps the server from starting.